A veterinary clinic's practice manager, Tomás, is the Primary Owner of the clinic's Claude Team plan. He is tired of matching a subscription charge in the books every month and would prefer a yearly one, but he isn't sure where to look for the option.

The place to start is the Billing settings. For a Claude Team plan on a monthly subscription, the Billing settings show a banner that confirms the current monthly plan. Tomás clicks the "Switch to Annual" button there to begin the move from monthly to annual billing. This route is open to Owners and Primary Owners of the Team plan. A confirmation screen then displays the total cost of the upgrade, and Tomás clicks "Confirm subscription" to complete it.